Zoom AI Companion is the AI assistant of Zoom, a company that describes itself as an AI-first work platform. It runs on what Zoom calls a "federated approach": Anthropic's Claude is used together with other third-party models. Anthropic's customer case study on Zoom, titled "Zoom AI Companion boosts user engagement and satisfaction with Claude," is filed under the Claude Platform.